The effort parameter is supported on Claude Opus 4.5, where its default on the Claude API is `high`. Defaults vary across the current lineup.

| Model | Default effort |
| :---- | :---- |
| Claude Opus 4.5 (deprecated) | `high` |
| Claude Fable 5.2 | `high` |
| Claude Opus 5.6 | `medium` |
| Claude Sonnet 5.6 | `medium` |
| Claude Haiku 5.5 | `medium` |

Of the four current models, only Claude Fable 5.2 shares the Claude Opus 4.5 default.